**Is there a token claim that tells Anthropic which Google Cloud project my Kubernetes nodes belong to? We use GKE with Workload Identity to call the Claude API.**

Yes, for identity tokens requested with `format=full`. An Anthropic federation rule, the Workload Identity Federation resource that decides which Google-signed tokens can be exchanged for Claude API access, accepts a `condition` on the project ID claim:

```text
claims.google.compute_engine.project_id == "my-project"
```

Substitute your own project ID for `my-project`. With that condition in place, the rule is restricted to the nodes of that one project. It applies to `format=full` tokens, so make sure your GKE workload asks for that format. Treat the condition as an addition to the other checks: keep the exact `claims.sub`, the `claims.email` and the `audience` in the rule's `match` block.